Tidio was founded in 2015 and began as a live chat solution. Over time it evolved into a comprehensive customer service platform focused on e-commerce. Anthropic's customer story about the company recounts that, as Tidio scaled, it observed support teams spending an enormous amount of time answering the same questions. Tidio later released Lyro, an AI agent powered by Claude.